**Q: Are HIPAA and zero data retention basically one checkbox for the Claude Messages API? I assumed the same fine print covered both.**

They are two separate statuses with different wording. For HIPAA, the Messages API's status is the single word "Eligible", and no details accompany it. For zero data retention, the status is longer: "Eligible (restrictions apply to Covered Models)". That status also carries a description of what it covers, namely standard API calls for generating Claude responses.

So the parenthetical about Covered Models, the group of models under restrictions, appears on the zero data retention status and not on the HIPAA one. What the two share is the applicable endpoint, which is `/v1/messages` in both cases.